**Q: A teammate told me the meeting passcode is a mandatory variable for every Android Meeting SDK setup that follows the Zoom plugin's reference. Do I always have to set it?**

No. The Zoom plugin's Android Meeting SDK reference, part of Anthropic's knowledge-work-plugins repository, marks `ZOOM_MEETING_PASSWORD` as "Conditional", so it is not required in every case. This variable holds the meeting passcode. When you need it, look in the Zoom invite details or retrieve it through the Meetings API. The variables the reference marks as required outright are `ZOOM_SDK_KEY`, `ZOOM_SDK_SECRET` and `ZOOM_ROLE`, while `ZOOM_MEETING_NUMBER` is required to join or start a meeting.